**More mask files than the Claude Code warning names**

When many empty read-only sandbox placeholders remain in a project on Linux or WSL2, the warning `Sandbox mask files left behind at write-deny paths` shows paths for up to three and only a count for the rest. Cleanup can therefore take several rounds. With no Claude Code session or leftover command using the files, delete each listed one using `rm <path>`, answering yes to any prompt about write protection. A fresh `claude doctor` run in that same folder then lists the following batch.